**Worked example: an invoice extractor with three symptoms**

A team extracts invoice line items using JSON outputs, the form of Claude's structured outputs in which the reply follows a supplied JSON schema. The feature is stable on the Claude API, Amazon Bedrock and its bedrock-runtime variant, Claude Platform on AWS, Microsoft Foundry, and Claude Models on Google Cloud, whether Anthropic managed or Google managed. This team uses the Claude API.

The first symptom is an invoice of many lines that yields an array with a single item. Each item ends in an optional `comment` holding long free text, a layout that can halt an array after the first entry. The team makes `comment` required, allows `null` for lines without one, and lists a short required `line_number` after it.

The second symptom is a `tax_breakdown` field returned as `{}`. Its schema names no keys. Listing them would be the fix if they were known, but tax names vary among invoices, so the team switches to an array.

With full arrays, responses grow longer, and the third symptom appears: `stop_reason: "max_tokens"`. The team raises `max_tokens` to about double the expected output, counting thinking tokens in that figure because they draw on the same limit and thinking is enabled by default on many models. Output that is never returned in the response can consume the limit too. A Java or PHP client would set `maxTokens`, and a C# or Go client `MaxTokens`.

While editing, the team notices that `purchase_order` is required yet absent from some invoices. Allowing `null` there addresses the risk of an invented value, and keeping it required avoids the tendency to skip optional properties.